**Questions Java Developers Ask About `client.files()`**

The Files API lets a program upload a file to Claude Platform and work with it afterward by its ID. The answers below apply to Anthropic's Java SDK, where `client` is the SDK client.

*Do I need a beta header?*
No. The Files API is out of beta, and you reach it through `client.files()` with no beta header. That requires Java SDK 2.56.0 or later. Code written for the `files-api-2025-04-14` header can be migrated off it.

*My document isn't on disk. Must I write it to a path first?*
No. The `.file(...)` method on `FileUploadParams.builder()` takes three kinds of input: a `java.nio.file.Path` (for example from `Paths.get(...)`), an `InputStream`, or a `byte[]`.

*What can I do besides upload?*
Four more methods sit beside `upload`. Three of them take the file ID as a `String`, and `.list()` is called without one:

```java
client.files().list();
client.files().retrieveMetadata(fileId);
client.files().download(fileId);
client.files().delete(fileId);
```

*How do I tell whether a file will expire?*
An upload returns a `FileMetadata` object, and its `expiresAt()` method gives an `Optional`. A file that was uploaded with no expiry yields an empty one. Read it through `client.files()` with no beta header, because requests that still send `files-api-2025-04-14` get the value back only when an expiry is set.

*Does a present `expiresAt()` mean the file is certainly deleted at that time?*
It doesn't. Expiry isn't a guaranteed-deletion control, so read File expiration in Anthropic's Files documentation before relying on it for data handling.